# How to Keep Background Work Running Through Claude Code Updates

Claude Code can run sessions in the background. The steps below rely on changes in versions 2.1.147 and 2.1.153.

1. **Send a session to the background, even mid-answer.** Type `/bg`. Since 2.1.153, running it while Claude is responding continues the response in the background session. Earlier versions dropped the response.

2. **Pin the sessions that matter most.** Open `claude agents` and press `Ctrl+T` on a session. Version 2.1.147 gave pinned background sessions three properties. They stay alive when idle. They are restarted in place to apply Claude Code updates. Under memory pressure they can still be shed, but only after non-pinned sessions.

3. **On macOS, look for the right name in Privacy & Security.** From 2.1.153, background agents are listed there as "Claude Code". The permissions you grant them are kept across upgrades.

4. **Watch for the npm update notice.** If Claude Code was installed globally with npm and that install can't auto-update, version 2.1.153 and later show a notice. The notice appears one time only. Run `/doctor` to see the list of fixes.

5. **Confirm how the last update went.** Run the following from your shell, which since 2.1.153 shows the result of your last update attempt:

```bash
claude doctor
```

Steps 2 and 3 cover what happens to background work when an update is applied. Steps 4 and 5 tell you when an npm global install can't auto-update and how the most recent attempt ended.